**The `reach` field of a Plugin**

`reach`, on a Plugin object in the Claude Plugins API (Claude Enterprise only), classifies how far the served version, the one claude.ai serves to members, reaches. Its value is `remote`, `privileged` or `contained`, or `null` if the version is not classified. `remote` means that the version declares an MCP server or a CLI, or something that counts as one. `contained` applies when the version is neither `remote` nor `privileged`. The value is normally worked out when a version is stored, under the rules of that time.